# Decision guide: which legal brief fits the need

The legal plugin in Anthropic's GitHub repository anthropics/knowledge-work-plugins offers a `/brief` skill intended for three situations. These questions sort a request into one of them.

**Is a situation developing that requires immediate legal attention?** Choose `/brief incident [topic]`. The incident brief is a rapid briefing for matters such as data breaches, litigation threats, regulatory inquiries and IP (intellectual property) disputes. Its purpose is fast context.

**Is there a specific legal question to research across internal sources?** Choose `/brief topic [query]`. A topic brief only synthesizes what is available in the connected sources, and the skill requires Claude always to state the limitations of what was searched.

**Does that question depend on current legal authority or case law?** Then a topic brief does not replace formal legal research. In this case the skill instructs Claude to recommend that the user consult outside counsel or a legal research platform; it names Westlaw and Lexis as examples.

**Is it the start of the day, with a need to scan email, calendar and contracts for legal-relevant items?** Choose `/brief daily`. This mode gives a morning summary of everything a legal team member needs to know to begin work. Its coverage depends on connections, because each of five kinds of source is checked only when connected: email, calendar, chat, CLM (contract lifecycle management) and CRM (customer relationship management).

Whichever mode is chosen, the output assists a legal workflow and is not legal advice. Qualified legal professionals should review it before it is relied upon.